A client service associate dreads the moment when a client asks about something promised last quarter and nobody can say whether it was done. She wants one list of what is outstanding and who owes it.

In Anthropic's Claude for Financial Advisors plugin, the document built by the `/pre-meeting` skill has a section called "Since We Last Met". The plugin's fictional Miller demo says that on a real client the open items come from the task list in the CRM (the client relationship system) and the correspondence comes from email. The sample sets out the items in a table with an owner and a status:

| Item | Owner | Status |
|---|---|---|
| Umbrella liability quote | Advisor | Open — carrier quote received, needs review |
| Update beneficiaries on rollover IRA | Millers | Done (7/18) |
| 529 options for new grandchild | Advisor | Open — draft comparison ready |